Before writing any parsing code, Olu, a frontend developer at a fintech firm, wants to sketch the columns for an admin table of his organization's key configurations. He has been guessing at names like "label" and "location".

The example response of the Claude API's beta List External Keys endpoint (`GET /v1/organizations/external_keys`) shows the actual names. An external key object in `data` looks like this, with the contents of `provider_config` trimmed to one field:

```json
{
  "id": "ekey_01SDCCSbTxrXDpWc1phhtcfK",
  "attachment": {
    "type": "attached"
  },
  "created_at": "2024-10-30T23:58:27.427722Z",
  "display_name": "prod-us-key",
  "geo": "us",
  "provider_config": {
    "type": "aws"
  },
  "type": "external_key",
  "updated_at": "2024-10-30T23:58:27.427722Z",
  "user_profile_id": "uprof_01SDCCSbTxrXDpWc1phhtcfK"
}
```

Olu maps his "label" column to `display_name` and "location" to `geo`. He adds columns for `id`, `created_at`, `updated_at` and `user_profile_id`. Both `attachment` and `provider_config` are nested objects, so his table reads into them. These names and values come from an example response.